**Q: I'm writing a Claude Code plugin and want it to start watching something in the background without the user kicking it off by hand. Does the manifest support that?**

It does. Claude Code 2.1.105, released April 13, 2026, added background monitor support for plugins. You declare it with a `monitors` key in the plugin's manifest, and that key is top-level rather than nested inside another one.

Monitors declared this way auto-arm, meaning they become active without a manual step. The release named two moments for that: at session start, or on skill invoke (when a skill is invoked). Users of your plugin need a version that includes this feature, which they can check with `claude --version`.